**Q: Is it true that Virtual Puppet Theater is just an open-source play project, not something headed for a product launch?**

Yes. Virtual Puppet Theater, Rene Hangstrup Møller's webcam-and-voice puppet show from the Built with Opus 4.7 Claude Code hackathon, has no objective beyond open-ended play, and as of June 2026 he said he had no product plans for it. The source code is on GitHub under MIT licensing, "if anyone wants to take it further." In building it, he used Claude for concept discussion, planning and code writing, and kept direction, architecture, review and decision-making for himself. The visual output is handled by the spatial reasoning of Claude Opus 4.7, refined through a screenshot-based feedback loop.